**How should I cut up retrieved text before sending it?**

*Designing the ingestion side of a RAG app on the Claude Messages API. I can send each retrieved page as one string or as many paragraphs. Does that choice show up in the citations?*

Directly. A `search_result` block has a `content` array of text blocks, and the text block is the smallest unit that can be cited: citations cover whole blocks, never substrings. The way you divide that array therefore decides how precise a citation can be.

Send a page as one large block, and each citation of it returns the complete page in `cited_text`. Send it as several short blocks with one topic apiece, and a citation can point at just the passage that supports the claim. If your interface shows the quoted evidence next to the answer, go with the paragraphs.